The no-change spread is the range of eval scores obtained by generating an artifact afresh several times from one unmodified prompt. It applies to Claude-powered apps where the prompt under iteration builds something, such as a retrieval index, and the eval scores that built thing. During a hill-climb, the loop of editing the app and re-running a fixed eval, this spread acts as a floor: the effect of a single edit has to clear it.